Jonas publishes open transit timetables through a Claude connector that needs no login. He copied a file-download setup from another project, in which Claude passes the caller's token along, and now Claude won't fetch his CSV exports.

The copied setup uses `credentials` set to `"include"` on its targets. In Claude's file transfers (the experimental MCP extension `io.modelcontextprotocol/files`), a target is the object that says where Claude sends or gets one file, and `"include"` makes Claude reuse the tool call's `Authorization` header. Claude refuses `include` targets when it calls the server without an `Authorization` header, which is Jonas's case. It also refuses them when the connector's listing says that it handles personal health data, and for some other connectors. In these cases, the target should set `credentials` to `"omit"`, and the URL should carry its own authorization, such as a short-lived signature.